# `renameSession()` in the TypeScript Agent SDK

`renameSession()` is a function in the TypeScript Agent SDK package `@anthropic-ai/claude-agent-sdk` that changes a session's title. It takes the session's UUID as `sessionId` and the new name as `title`, and it records the change by appending a custom-title entry. Both arguments are required, and the `title` must still contain characters once whitespace is trimmed. The returned promise resolves with no value.

```typescript
function renameSession(
  sessionId: string,
  title: string,
  options?: SessionMutationOptions
): Promise<void>;
```